**`app.connect()` in MCP Apps**

`app.connect()` is a method on an instance of the `App` class from the `@modelcontextprotocol/ext-apps` package. It establishes communication between an MCP App's user interface and the host, which is the Model Context Protocol application (Claude, for example) that renders the UI. Call it once, when the app initializes. In TypeScript it follows the creation of the instance:

```typescript
import { App } from "@modelcontextprotocol/ext-apps";

const app = new App({ name: "Get Time App", version: "1.0.0" });

// Establish communication with the host
app.connect();
```